**Interview practice: adaptive thinking on Claude Platform, with model answers**

*How many tokens would you budget for thinking?*
None. Adaptive thinking takes that job away from the developer. Claude works out for each request whether to think and how long to continue. The benefit shows in traffic that blends hard and routine requests, where the hard ones are reasoned through and the routine ones are not slowed down.

*Then what determines the amount?*
Claude looks at the complexity of the input and at whether reasoning would improve its answer. A multistep problem draws a long thinking block, and a factual question can draw none. For scale, in one test at default effort a two-option pricing problem used 90–163 thinking tokens, against 0–6 for a capital-city question.

*A loan-comparison tool gives quick, thin answers at the effort level you picked. What wording would you add?*
If every turn involves several steps, I would add this to the system prompt:

```text
This task involves multistep reasoning. Think carefully before responding.
```

If only one question is hard, I would close that user message with `Please think hard before responding.` and leave the other turns alone.

*The conversation is cached, and halfway through it shifts from small talk to a hard analysis. Is there a setting for that?*
Yes, per-message effort. Effort governs how often and how deeply Claude thinks, and the per-message form is the one to reach for when the appropriate depth changes in the middle of a cached conversation.